Sam from support has resigned, and the company plans to hand his address, support2@, to his replacement next week. The admin has removed Sam from the Claude organization and assumes that closes off Atlassian too.

It doesn't close it fully. The company connects Atlassian through Claude-issued auth, the beta identity source in Enterprise-managed auth (Team and Enterprise plans), where Claude signs members in and the service matches them by email. Claude signs only for current members, so removing Sam stops Claude from signing him in to connected services. Access already granted at a service, however, lasts until it expires.

The admin must also remove Sam from each connected service before the email address is reused. Otherwise a new person with that address could be signed in to Sam's old account.